A cautious account manager wants to see the reasoning behind a drafted message, and she worries that asking for a draft might send something to her contact before she has read it.

The compose-outreach skill in the Common Room plugin addresses both concerns. After the drafts, Claude adds signal notes of 2–4 sentences covering which signals were used and why, any assumptions, and alternative angles. She can check those notes against what she knows about the account.

Claude then offers: "Want me to enroll [Name] in a sequence with this angle?" The offer sends nothing. The skill says to enroll only when the seller asks to send or enroll, and it states the rule directly: "Never enroll unasked." If she only wants the drafts, the work ends with the email, call script, LinkedIn message and notes.